**Key improvements in Claude Code Action v1.0**

Claude Code Action v1.0, the GitHub action that runs Claude Code on pull requests and issues, has three key improvements according to its migration guide. The first is Automatic Mode Detection, which ends manual `mode` configuration. The second is Simplified Configuration, delivered through the unified `prompt` and `claude_args` inputs. The third is Better SDK Alignment, which the guide describes as closer integration with the Claude Code CLI.